A developer at a pet supply marketplace knows that an admin created something called "Support tools" for Claude in Slack. His script needs an identifier, and all he has is that name.

"Support tools" is a Claude Tag Bundle, a named set of access with optional instructions for Claude. Bundle IDs start with `capp_`, and listing the organization's Bundles reveals them. In the Python SDK, iterating over the result fetches more pages automatically:

```python
client = anthropic.Anthropic()

for bundle in client.beta.organization.claude_tag.bundles.list():
    print(f"{bundle.id}: {bundle.display_name}")
```

With the ID in hand, `retrieve` reads that single Bundle:

```python
bundle = client.beta.organization.claude_tag.bundles.retrieve(
    "capp_011CZkZjLP1cWxj5EtMmdgbq"
)
print(bundle.display_name)
```

Both calls belong to the Claude Tag API, a beta for Claude Enterprise organizations only. They need an Enterprise Admin API key with `read:claude_tag`.